**Questions and answers about Community Funding NZ**

**What is it for?**
Community Funding NZ lets an AI look up New Zealand community grant funders and draft applications to them. It does this by giving the AI direct access to a database of funders.

**How many funders are in the database?**
The database holds more than 380 New Zealand community grant funders.

**Who makes it, and where is it listed?**
All Too Human makes Community Funding NZ, and the listing appears in the plugins section of the Claude marketplace.

**Does it cost anything?**
No. The database is free, and All Too Human's listing states that there is no cost.

**Does a user need to log in?**
Community Funding NZ requires no login.

**How many tools does the plugin give the AI, and what are they called?**
It provides eight tools. In alphabetical order they are `flag_funder_detail`, `get_funder`, `list_filters`, `report_outcome`, `rounds_closing_soon`, `rounds_opening_soon`, `search_funders` and `suggest_funder`.

**Which tool names refer to funding rounds?**
Two of the eight do: `rounds_opening_soon` and `rounds_closing_soon`.

**Which tool names refer to funders?**
Four of the eight include the word: `search_funders`, `get_funder`, `suggest_funder` and `flag_funder_detail`. The two tools of Community Funding NZ whose names mention neither funders nor rounds are `list_filters` and `report_outcome`.